**Q: I'm new to IAM and unsure how much access to hand over. Which permissions does the Claude Security GitHub Action's role need on Amazon Bedrock?**

It needs very little. The IAM role that the Claude Security plugin's job assumes gets exactly one policy, and that policy allows two actions: `bedrock:InvokeModel` and `bedrock:InvokeModelWithResponseStream`. Four resource patterns limit those actions to Claude. Two cover inference profiles, with the `us.` and `global.` prefixes, and two cover foundation models. Attach nothing else to the role.

```json
{
  "Version": "2012-10-17",
  "Statement": [
    {
      "Effect": "Allow",
      "Action": ["bedrock:InvokeModel", "bedrock:InvokeModelWithResponseStream"],
      "Resource": [
        "arn:aws:bedrock:*:*:inference-profile/us.anthropic.claude-*",
        "arn:aws:bedrock:*:*:inference-profile/global.anthropic.claude-*",
        "arn:aws:bedrock:*::foundation-model/anthropic.claude-*",
        "arn:aws:bedrock:::foundation-model/anthropic.claude-*"
      ]
    }
  ]
}
```